**Can line numbers serve as keys for batch output?**

*My small test batch came back in the order I sent it, so I'm planning to treat line 1 of the results as request 1. Safe for production?*

No. A test that happened to line up is no guarantee, because the Message Batches API can return results in any order. A batch created with `my-first-request` followed by `my-second-request` can produce a results file where `my-second-request` comes first.

Always match on `custom_id`, the unique identifier you attach to each request at creation, which comes back on every result line. In the Python SDK, a dictionary makes position irrelevant:

```python
import anthropic

client = anthropic.Anthropic()

outcomes = {}
for result in client.messages.batches.results("msgbatch_01HkcTjaV5uDC8jWR4ZsDV8d"):
    outcomes[result.custom_id] = result.result

print(outcomes["my-first-request"].type)
```